Two dated identifiers name the server-side strategies of context editing on the Claude API. `clear_tool_uses_20250919` selects tool result clearing, and `clear_thinking_20251015` selects thinking block clearing. The feature is in beta, so requests need the header `context-management-2025-06-27`. In the Python SDK, tool result clearing with default options looks like this:

```python
response = client.beta.messages.create(
    model="claude-opus-5-6",
    max_tokens=4096,
    messages=[{"role": "user", "content": "Search for recent developments in AI"}],
    tools=[{"type": "web_search_20250305", "name": "web_search"}],
    betas=["context-management-2025-06-27"],
    context_management={"edits": [{"type": "clear_tool_uses_20250919"}]},
)
```